**Q: I assumed everything Anthropic publishes on prompting is specific to Claude. Is that right? I'm putting together reading for new hires on the broader skill.**

That assumption is mistaken. Anthropic has a blog post on best practices for prompt engineering that addresses the general craft, beyond Claude-specific techniques, so it fits your reading list:

```
https://claude.com/blog/best-practices-for-prompt-engineering
```

Take care not to confuse it with the similarly named "Prompting best practices" page on the Claude Platform site. That page is the living reference for Claude prompting techniques and carries model-specific tuning guidance for Claude's latest models. Assign the blog post for general skill, and send new hires to "Prompting best practices" when they work on prompts for Claude.